**Q: How does a Claude Code status line script find the terminal width?**

Read the `COLUMNS` environment variable. Claude Code 2.1.153 (May 28, 2026) began passing two environment variables, `COLUMNS` and `LINES`, to status line commands, which are the commands that produce the status line text. The purpose of the change was to let scripts size their output to the terminal width.

A shell script can read them like any other variable:

```bash
echo "width=$COLUMNS lines=$LINES"
```

A script can use `COLUMNS` to shorten a long string so that it fits. If you're unsure whether your installation includes the change, check it with `claude --version`.